What has to shrink before a second install can join an MCP tunnel in Claude Enterprise for a certificate option change? That depends on what is running. Where two added hosts exist, one of them comes off. Where Helm is in use and three pods and hosts are already running, one install's `gateway.replicaCount` is reduced, and that reduction is applied first. Both actions serve the same rule, the limit of three tunnel clients, above which one client can be refused.